**Q: Any decent runway model should be tested both with and without growth. I assume the sample hiring report in Anthropic's Agent SDK recipes does that?**

It does. `hiring_decision.md`, the made-up sample report in the chief of staff agent folder of anthropics/claude-cookbooks, models post-hiring runway (how long the cash lasts) in two cases. The conservative case assumes no revenue growth and yields 32.9 months. The second case projects month by month with revenue compounding at 15% month over month, tracking revenue, net burn (gross burn minus revenue) and cumulative cash from July to December 2024. Net burn falls from $256,500 in July to $6,706 in November and reaches -$80,788 in December. The report names November 2024, five months after hiring, as the break-even point.